**Where does the security-guidance plugin log what it's doing?**

*Question:* I put the security-guidance plugin into Claude Code yesterday and haven't seen a single review since. Does it keep a log somewhere, or am I just guessing?

*Answer:* It keeps one. The security-guidance plugin, which has Claude review its own code changes for vulnerabilities during a Claude Code session, records runtime diagnostics in this file:

```text
~/.claude/security/log.txt
```

Open that file before trying anything else when the plugin's reviews fail to show up. The common reasons a layer skips are a working directory outside git, a session with neither Anthropic authentication nor a third-party provider, and a `security-patterns.yaml` file that can't be read because PyYAML won't import.